**Fields a gateway still sees with pre-release betas off**

An LLM gateway can keep receiving `output_config.effort`, the adaptive reasoning `thinking` field and mid-conversation `role: "system"` messages after developers switch off Claude Code's pre-release capabilities. It also still gets the `anthropic-beta` values for extended context, interleaved thinking, effort and subscription OAuth, plus whatever developers supply in `ANTHROPIC_BETAS` or `CLAUDE_CODE_EXTRA_BODY`. Where auto mode's server-side classifier review remains active, as when the **Auto mode server** row in `/status` reads `Enabled`, its beta value and `safeguards` field arrive too. None of these are removed by `CLAUDE_CODE_DISABLE_EXPERIMENTAL_BETAS=1`.